**I assumed the QuickStart accounting plugin only lets Claude look at records, with no way to change them. True?**

The tool names in QuickStart's Claude marketplace listing point the other way. Next to `read_record` and `list_records`, the plugin lists `create_record`, `update_record` and `delete_record`, whose names refer to adding, changing and removing records. It also lists `execute_record_action` and `execute_record_transform`. Three more record tools have names about retrieval: `read_record_sublist`, `get_record_model` and `get_record_apply_candidates`. The listing's description agrees with the broader reading, since it says that users can "take action" as well as get answers from their financial data.